**Q: What goes inside the script for an async `PostToolUse` test hook in Claude Code? I only care about TypeScript and JavaScript files.**

Claude Code passes a command hook its input as JSON on stdin. This script reads it, pulls out the file path with `jq`, exits 0 for anything that isn't `.ts` or `.js`, and runs `npm test`:

```bash
#!/bin/bash
INPUT=$(cat)
FILE_PATH=$(echo "$INPUT" | jq -r '.tool_input.file_path // empty')

if [[ "$FILE_PATH" != *.ts && "$FILE_PATH" != *.js ]]; then
  exit 0
fi

RESULT=$(npm test 2>&1)
EXIT_CODE=$?

if [ $EXIT_CODE -eq 0 ]; then
  MSG="Tests passed after editing $FILE_PATH"
else
  MSG="Tests failed after editing $FILE_PATH: $RESULT"
fi
jq -nc --arg msg "$MSG" '{hookSpecificOutput: {hookEventName: "PostToolUse", additionalContext: $msg}}'
```

The last line reports the outcome through `additionalContext`. With `"async": true` on the hook, Claude receives that text on the next conversation turn, and it isn't shown in your terminal.